A team behind a clinic scheduling assistant is comparing options for keeping model processing in one country. They have heard that Claude can be told where to run, but they want to know whether that works with every model and how it relates to Anthropic's data handling programs.

The feature is data residency on Claude Platform. Its `inference_geo` parameter controls where model inference runs: `"us"` keeps it on US-based infrastructure, and `"global"`, the default, allows any available geography. Support is limited to select models, such as Claude Opus 4.6, Claude Sonnet 4.6 and Claude Haiku 5.5. Older models don't support the parameter, and a request that includes it returns a 400 error.

On data handling, data residency is eligible for HIPAA readiness, and it is also eligible for zero data retention, with restrictions applying to Covered Models. The team should confirm its model first.